A team that uses only one launch tracker does not have to supply MCP URLs for the others, because unconfigured MCPs are skipped by both the orchestrator and the ticket-reading worker `tracker-reader`. The available variables are `LINEAR_MCP_URL`, `ATLASSIAN_MCP_URL`, `ASANA_MCP_URL` and `GDRIVE_MCP_URL`, exported alongside `ANTHROPIC_API_KEY`. One command follows the exports:

```bash
../../scripts/deploy-managed-agent.sh launch-radar
```

That command deploys Launch Radar, the Managed Agent template in Anthropic's anthropics/claude-for-legal repository that scans trackers for launches likely to need legal review.